**Advisor or orchestrator: when a second Claude model is worth trying**

Multimodel architectures belong to the tradeoff group of cost levers on Claude Platform, together with model choice, effort, output caps and session budgets, and an elapsed-time clock. Those levers exchange cost for intelligence. The other group, free wins, lowers spend at equal quality: prompt caching, token hygiene, a prompt audit against the model you run, and batch processing. A workspace spend limit is the backstop for both. The multimodel levers are narrower than caching, and Anthropic measured two shapes.

| | Advisor | Orchestrator |
| --- | --- | --- |
| Problem it addresses | A lower-cost model stalls only on hard decisions | The work exceeds one context window |
| What you do | Give the lower-cost model a second model to consult | Split the work and hand the parts to lower-cost models |

The advisor carries a condition: it can help only when your model actually consults it. Two measurements come first. Price the advisor's model running alone at low effort, and measure the consult rate, meaning how often your model asks for advice.

Many problems need no second model at all. When quality is fine and the bill is too high, try lower effort on the model already in use. When quality falls short, restore effort if you had lowered it. If you had not, try the next model tier up at its default effort, such as Claude Opus 5.5 in place of Claude Sonnet 5.5.